A stored workspace rate limit on Claude Platform is not always the enforced one. When a script sets a workspace limit above the organization's, the value is kept, yet the lower of the two limits is what applies. The interface that behaves this way sets workspace rate limits from code and also reads the current rate limits for the organization and its workspaces. It is the Rate Limits API.